To choose between several versions of a screen, a user can lay the variations next to each other on a design canvas inside a Claude chat, after first taking inspiration from real apps and landing pages. Every one of those designs opens fullscreen, on a desktop or a phone, where it can be reviewed and edited visually. This workflow belongs to Subframe, a UI design plugin in the Claude marketplace.